Every dawn, a farming co-op's cron job wakes a pile of scripts that gather field data, call Claude and post a crop report. The lone developer wants to retire that plumbing in favor of a hosted agent, while the charges keep arriving through AWS.

Claude Managed Agents fits, and it is available on Claude Platform on AWS, the Anthropic-operated offering billed through AWS Marketplace. It includes agents, environments, sessions, scheduled deployments, credential vaults, memory stores, webhooks, multiagent orchestration and self-hosted sandboxes.

Three things work differently from first-party Claude Managed Agents. A session needs reauthentication after 6 hours without user events. A session on a self-hosted environment cannot attach memory stores. A self-hosted worker authenticates with AWS IAM (SigV4) or an API key generated in the AWS Console, not an environment key. The developer should check the design against those three points before building.